A charity's donation platform uses Claude to pull pledge amounts out of emails, and its major-gift record requires `minimum: 100`. The team lead has learned that the SDK strips this constraint before the request goes out, and she wants to know whether anything will catch a pledge of 40.

That depends on the helper. In structured outputs, the Claude Platform feature that returns JSON matching a schema, most SDK helpers remove unsupported constraints like `minimum` from the schema sent to Claude. A helper that validates responses then compares the reply with the original schema and all of its constraints. That comparison runs in the application's own code, so an amount of 40 is tested against `minimum: 100` there.

The check happens only if the helper validates responses. She should confirm that hers does before relying on it. If it doesn't, the helper will not enforce the limit on the reply.